A ticket-resale marketplace embedded its pricing agent in the same web server that receives incoming event callbacks. To get tidy shutdowns, a developer plans to register termination handlers inside the agent code, copying what a colleague did for a standalone nightly job.

The colleague's approach suits only the standalone case. In Claude Managed Agents (beta), the SDK's `EnvironmentWorker`, which runs sessions in a self-hosted sandbox, installs no signal handlers, so cancellation is your job, and where you put it depends on the process.

For the nightly job, where the worker is its own process, write a signal handler so that SIGTERM and SIGINT cancel the worker. For the marketplace's webhook server, cancel the worker from the server's own shutdown hook. A worker hosted there must not take over the server's signals.